**Q: etoro AutoBuilder: what is it?**

AutoBuilder is an AI system at etoro, the multi-asset social trading and investing platform, that takes a Jira ticket through to a shipped feature. That description comes from Anthropic's customer case study on etoro's 2026 work with Claude, which names AutoBuilder as an example of AI sitting at the center of how fixes reach traders. It appears next to a second system, AutoFix, and the two have different jobs. AutoBuilder starts from a ticket and ends with a feature, while AutoFix picks up bugs in etoro's new mobile app and resolves them unattended.